**With the regex kind of tool search, who writes the patterns? I'd hate to maintain one for every tool.**

Claude writes them, so there's nothing for you to maintain. When a request includes the regex variant of the tool search tool, `tool_search_tool_regex_20251119`, Claude constructs a regex pattern whenever it needs to find a tool, and the API runs the search over your catalog.

```json
{"type": "tool_search_tool_regex_20251119", "name": "tool_search_tool_regex"}
```

The queries are Python `re.search()` patterns, not natural language. Matching is case-insensitive, and a pattern can be at most 200 characters. A pattern like `"get_.*_data"` would match both `get_user_data` and `get_weather_data`. The variant is available on Claude 4.5 and later models.